A team that wants its repositories monitored by a managed service, or that wants vulnerability scans run on Claude Mythos, should not reach for the Claude Security plugin that installs into Claude Code. Those two needs point to the Claude Security product, which is offered on the Enterprise plan. In a session, the plugin scans with the models you have access to in Claude Code, so the similarly named product and plugin answer different needs.